**Got a curl one-liner for fetching an org webhook endpoint from the Claude API?**

This command retrieves one organization webhook endpoint, meaning one that belongs to the organization instead of a workspace. Set `WEBHOOK_ENDPOINT_ID` to the endpoint's ID and `ANTHROPIC_API_KEY` to your key, then run:

```bash
curl https://api.anthropic.com/v1/organizations/webhooks/$WEBHOOK_ENDPOINT_ID \
    -H 'anthropic-version: 2026-10-21' \
    -H 'anthropic-beta: webhooks-2026-10-07' \
    -H "Authorization: Bearer $ANTHROPIC_API_KEY"
```

The key travels in the `Authorization` header as a bearer token. Keep the `anthropic-beta` line, because this API is in beta and returns `404` without it. You'll also see `404` until Anthropic turns organization webhook endpoints on for your organization, and organizations with HIPAA readiness enabled can't use them.